# Worked example: a new module and a notebook edit with the Python Agent SDK

An agent running on the Python Agent SDK is asked to move a helper function out of a Jupyter notebook and into its own file. Two tools cover the job.

**First, the module.** `Write` takes an absolute `file_path` and the `content` string:

```python
{
    "file_path": "/home/dev/analysis/clean.py",
    "content": "def clean(rows):\n    return [r for r in rows if r]\n",
}
```

No `clean.py` existed, so the output has `type` set to `"create"`. Overwriting an existing file would have produced `"update"`. The output also returns `filePath` and `content`, and the optional `userModified` is True if the user edited the proposal before accepting it.

**Second, the cell.** `NotebookEdit` changes a notebook cell. It requires `notebook_path`, an absolute path, and `new_source`. The optional keys are `cell_id`, `cell_type` (`"code"` or `"markdown"`) and `edit_mode` (`"replace"`, `"insert"` or `"delete"`).

```python
{
    "notebook_path": "/home/dev/analysis/report.ipynb",
    "cell_id": "setup-cell",
    "new_source": "from clean import clean",
    "cell_type": "code",
    "edit_mode": "replace",
}
```

The output reports `new_source`, `cell_type`, `edit_mode`, `notebook_path`, the notebook's programming `language`, and `cell_id` when available. Since this edit is a replace, `old_source` holds the earlier cell text, as it also does for a delete. `original_file` and `updated_file` contain the notebook before and after the edit.

**Third, the failure check.** The output has an `error` key, but its value is an empty string. The application learns of a failed edit from `is_error` on the `ToolResultBlock`, the SDK's content block for a tool result.

```python
def notebook_edit_failed(block) -> bool:  # block is a ToolResultBlock
    return bool(block.is_error)
```